**Finding `VPC_ID` and `PRIVATE_SUBNETS` for Claude apps gateway**

`VPC_ID` and `PRIVATE_SUBNETS` are shell variables that tell the AWS walkthrough for Claude apps gateway, the private endpoint for Claude Code sessions, which network to use. If the VPC ID isn't at hand, run `aws ec2 describe-vpcs`. Then list that VPC's subnets:

```bash
aws ec2 describe-subnets --filters "Name=vpc-id,Values=<your-vpc-id>" \
  --query 'Subnets[].{ID:SubnetId,AZ:AvailabilityZone,CIDR:CidrBlock}' --output table
```

From the table, choose two private subnets in different Availability Zones.